# Worked example: a customer-managed key on Claude Models on Google Cloud (Anthropic managed)

Priya runs an application on Claude Models on Google Cloud (Anthropic managed) and wants to set up a customer-managed key (CMEK), an encryption key that her organization holds and Anthropic uses to encrypt its data.

**Access.** Her first check is whether the organization can use customer-managed keys at all. Access comes from Enterprise Frontier Safeguards (EFS), from a request to the Anthropic account team for organizations going without EFS, or from applying for Enterprise Data Controls. She notes that EFS is a beta offering, provided under the organization's agreement with Anthropic, such as the Internal use only terms, the Commercial Terms of Service, and the Service Specific Terms.

**Role.** A colleague assumes she has to be an Organization Admin, which is the usual requirement for attaching keys. On this platform, she needs `roles/claude.admin` instead.

**Entry point.** She starts in the Google Cloud console and opens the Claude Console from there. Then she follows the steps for bringing her own key in the "Add cloud resources" procedure.

**Bucket.** The same colleague asks whether they must create a bucket first. They don't: using a key here requires no bucket.

**Side effects.** Before going ahead, Priya reviews what changes. Some features are turned off by a key, so she compares that list with what her application uses. She also tells the team that attaching the key can enable Access Transparency for the workspace, and that nobody can disable Access Transparency afterward.